Work produced in a Claude conversation, Claude Docs included, can be saved straight to Box as a new file or as an updated one. Users can also see content in a preview next to the conversation and request revisions to it. These abilities belong to the Box connector in the Claude marketplace, with one condition: binary files can be uploaded or downloaded only after an administrator has enabled the relevant Box MCP Server tools.